# `/login` for a `-p` command or Agent SDK program

`/login` signs in again at the interactive Claude Code prompt, and it also repairs a non-interactive `-p` command or an Agent SDK program that uses a saved login whose OAuth token was revoked or expired. Run `claude` in the same environment, complete `/login`, and then rerun the command or program. Automation that can't sign in interactively should authenticate another way: with `ANTHROPIC_API_KEY`, or with a long-lived token generated by this command:

```bash
claude setup-token
```